**If I move an old chat out of its project, will retention delete it right away? What if I delete the project?**

Neither action makes the chat immediately eligible for deletion. In Claude Desktop on third-party (3P), a chat or task that leaves its project starts a new retention period for automatic deletion. That happens in both cases you mention: when the user takes the chat or task out of the project, and when the user deletes the project.

The period's length comes from the key for that kind of session, `chatSessionRetentionDays` for a chat and `taskSessionRetentionDays` for a task. This rule is part of the project-based retention in version 20.10192.0 or later. Earlier versions delete each chat and task by its own idle time.